The owner of a twelve-person engineering shop wants his staff to sit the Claude exams. He asks where they study, who is allowed to test, and whether joining costs anything. Preparation courses for each credential in the Claude Certification Program are available in the Anthropic Partner Academy, Anthropic's free training platform for partners. The exams are available to members of the Claude Partner Network, so his firm needs to be a member. According to Anthropic's July 23, 2026 announcement, firms can join the network and register practitioners at claude.com/partners, and membership is free. His steps are to join at that address, register his engineers as practitioners, and point them to the Academy course for the credential that matches each person's role.